**`client.beta.tunnels` in the Anthropic TypeScript SDK**

`client.beta.tunnels` is the beta Tunnels resource. Three of its methods return a `BetaTunnel`: `create` (POST /v1/tunnels), `retrieve` (GET /v1/tunnels/{tunnel_id}) and `archive` (POST /v1/tunnels/{tunnel_id}/archive). The last two take the tunnel ID as their first argument. The `list` method sends GET /v1/tunnels and returns a `BetaTunnelsPageCursor`. Below, `{ ...params }` stands for the request parameters object.

```ts
client.beta.tunnels.create({ ...params }) // -> BetaTunnel
client.beta.tunnels.retrieve(tunnelID, { ...params }) // -> BetaTunnel
client.beta.tunnels.archive(tunnelID, { ...params }) // -> BetaTunnel
client.beta.tunnels.list({ ...params }) // -> BetaTunnelsPageCursor
```